Better variable names, code comments added for readability and generated unit tests are the three automatic outputs of a system meant to raise code quality and security in CI/CD pipelines. Anthropic's customer case study presents it as an innovative use of Claude that was already being pioneered: an AI post-processing system at the cybersecurity company Palo Alto Networks.